When someone tells a smart-home assistant to set up movie night, Claude Opus 5.6 calls a function with a room, a brightness level and a blind position. The developer built a live preview that lights up each setting as it streams in. On some calls the preview stays blank and then shows all three settings together.

The function uses strict tool use, the Claude API option enabled with `strict: true` on a tool, which guarantees schema validation on tool names and inputs. Streamed strict tool inputs have two possible delivery patterns. They can come one parameter at a time, or they can come all at once at the end of the call.

Neither pattern signals a fault, so the preview has to handle both. It can display a waiting state until input appears, then fill in whatever has arrived, whether that is one setting or the full set.